`scvi.model.SCVI.setup_anndata` in scvi-tools accepts two kinds of covariates. Continuous ones go in `continuous_covariate_keys` and categorical ones in `categorical_covariate_keys`, each given as a list of names. The scvi-tools skill in Anthropic's Bio-Research plugin shows an example of each in its data preparation reference:

```python
scvi.model.SCVI.setup_anndata(
    adata,
    layer="counts",
    batch_key="batch",
    continuous_covariate_keys=["percent_mito", "n_genes"]
)

scvi.model.SCVI.setup_anndata(
    adata,
    layer="counts",
    batch_key="batch",
    categorical_covariate_keys=["donor", "technology"]
)
```